A car-dealership group's demo went well: one PDF floor-plan financing agreement in, one tidy summary from Claude out. Management now wants it in every dealership, and the developer must say what changes between a demo and production on the Claude API.

Three deployment considerations apply to legal summarization:

1. **Liability.** Errors in summaries could lead to legal liability for the organization or its clients. Add disclaimers or legal notices stating that the summaries are generated by AI and should be reviewed by legal professionals.
2. **Document types.** Files might arrive as PDFs, Word documents or text files. The extraction pipeline must convert every format the product expects to receive.
3. **Parallel calls.** A long document with many tokens might take up to a minute to summarize. For large collections, send API calls in parallel, checking Anthropic's rate limits for the maximum number allowed.